**Our inputs are all intact, yet a Claude Managed Agents dream still failed. What else can go wrong, and can I switch exhaustively on the error types?**

The pipeline itself can fail. For a dream, the research-preview job that reorganizes a memory store from past transcripts, these `error.type` values describe pipeline problems:

- `timeout` means the pipeline ran past its runtime budget.
- `internal_error` is an unclassified pipeline failure.
- `memory_store_org_limit_exceeded` means your organization reached its memory-store cap while the pipeline was provisioning working storage.

An exhaustive switch isn't safe, because the documented list of dream errors is non-exhaustive. Handle these three and the input errors (`input_memory_store_too_large`, `input_memory_store_unavailable`, `input_session_unavailable`), then add a default branch for any type you don't recognize.